A platform engineer built a bot that checks project proposals for security risk, but it knows only what each proposal says. It misses company rules and earlier decisions that authors forgot to mention.

Anthropic improved its own automated project security review (PSR) application by supplying that kind of context. Deputy CISO Jason Clinton wrote on July 21, 2026 that the team connected the application to an internal knowledge index covering organization-wide policies, past decisions and related systems. The connection gives a better understanding of potential risk and captures information missing from the PSR, without creating an unnecessary speed bump. Clinton says this one implementation saved the majority of the AppSec (application security) team's time.

The team also created a Claude Code skill, which allowed Claude to fan out further and capture additional context wherever it lived.